A wrapper library that reaches past the documented interface of Anthropic's Python client takes on an upgrade risk. It may work today and fail after the `anthropic` package moves up one minor version, with no new major release involved. Such a failure is within policy: although the package generally follows Semantic Versioning, minor releases may change pieces that are technically public yet not intended or documented for external use. The Anthropic Python SDK calls these pieces library internals.